Having a working active profile is no safety net on an Anthropic CLI (`ant`) older than 2.17.0. If the environment selects a saved login by a name that doesn't exist, those versions pass over it silently and never turn to the active profile. With no key, token, federation or platform settings available either, the Claude API request goes out unauthenticated. On such a version, compare the names from `ant profile list` with the value of `ANTHROPIC_PROFILE`.